**Q: Our config validator only accepts low, medium and high for effort. Is that the complete list for Claude Opus 5?**

Your validator is two values short. When Claude Opus 5 was released on July 24, 2026, it supported the full effort ladder of five levels: `low`, `medium`, `high`, `xhigh` and `max`. The top level, `max`, is intended for capability-critical work.

The missing values matter because effort is the primary control for steering Claude Opus 5, and a three-value list locks your callers out of the upper end. While you are editing the validator, add one cross-check: on Claude Opus 5, `thinking: {"type": "disabled"}` is accepted only at `high` or below, and pairing it with `xhigh` or `max` returns a 400 error.